**More samples for v3 only?**

*I want a tighter interval on my best variant in a Claude eval hill-climb. My plan was to copy v3 into a fresh round, run it more times there and leave the baseline alone. Sound?*

Change both halves of that plan. A fresh round directory isn't needed, because the report recomputes from whatever rows are in `results.jsonl`. Append the extra reps (repeated runs of the cases) to v3's existing `results.jsonl` and rebuild the report, and the interval reflects the added rows. Append reps to the baseline's `results.jsonl` too, so the comparison between the two stays fair. Rebuild after the runner has exited, since a build during the run shows scores from only the cases that have landed so far.